**What does the ethics lesson in Claude Academy's course for schoolteachers actually cover?**

The Claude Academy course AI Fluency for K-12 Educators includes a lesson on ethics and responsible AI use, and it has three goals. First, you learn to apply Delegation (deciding what is worth handing to AI) and Diligence (verifying, attributing and owning the result) to decisions about student data. Second, you reflect on your values and pick out the ethical concerns that matter most to you. Third, you draft personal ethical commitments for how you will use AI in your own practice. A 10-minute video supports these goals by following Ms. Okafor, a 7th grade science teacher, as she uses AI to work with data and improve her instruction.